As in-house counsel at an architecture practice, Helen is sketching next quarter's review of how staff use Claude. Her outline already covers Cowork and Claude Code, and she is unsure whether work done in the browser needs a separate process.

According to Anthropic's changelog entry of September 18, 2026, work people do with Claude in the browser can now be part of the same compliance review as Cowork and Claude Code. The reason is an addition to the Compliance API: its local session endpoints return transcripts, or session records, from Claude in Chrome. The feature was announced in beta for Claude Enterprise organizations.

Helen's practice is a Claude Enterprise organization, so she adds Claude in Chrome to the same outline and marks it as beta. She asks the IT team to retrieve the transcripts using the existing Compliance Access Key with the `read:compliance_user_data` scope.